**Q: I'm new to Zoom Cobrowse. My backend stores a PIN in its records and the customer SDK reports one too. Which do I put on screen?**

Show the one from the customer SDK. The Cobrowse preflight runbook in the partner-built Zoom plugin, published in the anthropics/knowledge-work-plugins repository, says the customer SDK event `pincode_updated` should be the only source of the user-facing PIN. The customer is the role that starts the session, and the agent, the role that joins it, must join with that same PIN. Provisional or debug PIN values from your backend records should not be displayed. When the PIN source is wrong, the runbook lists `Pincode is not found` / error `30308` as the common symptom.